`plutil did not finish converting it` is text that can appear on the `Detail:` line of Claude Code's `Unable to read managed policy settings.` error. In versions before v2.1.321, it can mean that Claude Code timed out while reading a macOS managed preferences profile that was valid. The remedy is to update to v2.1.321 or later. Those versions name the cause and read the profile a second time after a timeout.